**I'm new here. My team keeps everything in Wrike, and I've just started using Claude. Is there some way to get the two talking to each other?**

Yes. Wrike is listed as a plugin in the Claude marketplace, at claude.com/marketplace/plugins/wrike, under the tagline "Manage, update and move work forward from Claude". According to the listing, the plugin gives you access to your Wrike workspace directly from Claude, so that you can plan, prioritise, update and track work there. The listing page has an "Add to Claude" link, which opens in a new tab. It also names the individual tools that come with the plugin, such as `search_items`, `create_task_item` and `update_items`.